**Q: For a Zoom Video SDK YUV420 frame, I index the Y, U and V buffers with the same x and y, correct?**

Only the Y buffer uses the pixel's coordinates unchanged. In the conversion loop of the Zoom plugin's WinForms guide (anthropics/knowledge-work-plugins), Y is read at full resolution, while U and V are read at half resolution in both directions: both `x` and `y` are divided by 2. Each buffer also uses its own stride, meaning its row length in the buffer: `yStride`, `uStride` and `vStride`.

```cpp
int Y = yBuffer[y * yStride + x];
int U = uBuffer[(y/2) * uStride + (x/2)];
int V = vBuffer[(y/2) * vStride + (x/2)];
```

Because of the integer division, a 2×2 block of pixels reads the same U and V values.